**Response shape of `/v1/organizations/analytics/user_usage_report`**

`GET /v1/organizations/analytics/user_usage_report`, the Claude API's legacy Get Per-User Token Usage endpoint for Claude Enterprise organizations (`read:analytics` scope), answers a successful request with HTTP 200 and a JSON object that has five top-level fields:

- `data`: the array of usage rows for this page.
- `data_refreshed_at`: the timestamp of the export that served the response, or null when no export covers the range yet.
- `has_more`: whether another page is available.
- `next_page`: an opaque cursor, or null when `has_more` is false.
- `organization_id`: the organization's ID, for example `org_013FP9SaFPBg7Kw7fetjn6cF`.